**A colleague told me every Claude model with async tools on the Claude API also has them on bedrock-runtime. True?**

Almost, with one exception. Claude Mythos 5 supports async tools on the Claude API but is not listed for Amazon Bedrock (bedrock-runtime). Async tools are the Messages API feature in which a `tool_result` with `status: "running"` keeps a slow call open until your app sends the outcome.

The 13 models available on bedrock-runtime are Claude Fable 5.2, Claude Fable 5.1, Claude Fable 5, Claude Mythos 5.2, Claude Mythos 5.1, Claude Opus 5.6, Claude Opus 5.5, Claude Opus 5, Claude Opus 4.8, Claude Sonnet 5.6, Claude Sonnet 5.5, Claude Sonnet 5 and Claude Haiku 5.5. For these models, the feature works through InvokeModel, not Converse, and isn't offered in AWS GovCloud.